Two requests land on a security architect's desk at a children's hospital: developers want Claude Code's cloud work to reach their github.com repositories, and they want it to download from a package registry. The hospital is on Claude Enterprise with a Business Associate Agreement (BAA) with Anthropic, and the developers assume the agreement covers both.

It doesn't cover data that leaves either way. Under the unified HIPAA configuration, the setting for organizations that handle protected health information, GitHub access and network access can each open an outbound path from Claude Code cloud sessions, and the BAA doesn't cover data that leaves through them. The architect should review the hospital's own network policy before deciding on either. Leaving GitHub off doesn't close that path fully, because sessions can still use GitHub accounts that developers connected before the configuration was applied.